Four tools make up the Claude marketplace plugin that simulates how funds may be classified under the European Commission's proposed SFDR 2.0 framework. Three of them carry `sfdr20` in their names: `sfdr20_check`, `sfdr20_check_by_query` and `interpret_sfdr20_result`. The remaining one is `search_securities`. All four are listed for the plugin named Clarity AI.